**Q: If the teacher plan is running over its page cap, I figure the `k12-lesson-differentiation` skill can just cut the "why this works" notes. Correct?**

No, those stay. Check O4 (rationale notes) in Anthropic's `k12-lesson-differentiation` skill requires the teacher plan to contain both a `Why this works (1)` and a `Why this works (2)` section, and they cannot be dropped to meet page caps. Other content gets tightened instead. Being present is only part of passing: each section has to name a specific tier design choice and state a reason for it. A generic line such as "scaffolds help learners" fails the check.